A hotel group's concierge assistant should sound and behave alike at every property, except for one pirate-themed family weekend that calls for a sillier voice. The developer considers cloning the entire setup for those two days.

In Claude Managed Agents, the shared definition belongs on the Agent, a persisted, versioned object created at `/v1/agents`. It defines capabilities and persona: model, system prompt, tools, MCP servers and skills. Sessions, the stateful interactions created at `/v1/sessions`, reference that agent by ID, so all properties draw on one definition.

For the themed weekend, no clone is needed. A session can override `model`, `system` or `tools`, and the override applies to that session only. The weekend's sessions override `system` with the pirate persona, while the agent object and the other properties' sessions keep the standard voice. A change meant for everyone belongs on the agent.